**Giving Claude a note about a document without having it quoted**

Priya builds a tenant-help assistant for a property management company. She has been pasting remarks such as "written for the north building" into the top of each policy text, and she worries those remarks will be quoted back as if they were policy.

The Claude API's citations feature, available on all current Claude models, has a place for this. A document block accepts an optional `context` string, set at the block's top level next to `type`, `source`, `title` and `citations`. Claude can draw on `context` when shaping an answer, but that text is never available for citation. In Python:

```python
document = {
    "type": "document",
    "source": {"type": "text", "media_type": "text/plain", "data": "Bins are collected on Mondays."},
    "title": "Waste Policy",
    "context": "This policy was written for the north building.",
    "citations": {"enabled": True},
}
```

Priya moves her remarks out of `data` and into `context`.